**Q: We moved our nightly report job into a Claude batch, and each request that uses async tools came back `errored`. Is something malformed?**

Probably not. Batch processing on the Claude API is not available with async tools. Inside a batch, a request ends with an `errored` result when it includes either of these:

- the wait tool, which Claude calls to wait on an async call
- `status`

Retrying those requests in a new batch gives the same outcome as long as either one is present. To keep async tools for the report job, send those conversations as direct Messages API requests. To keep batch processing, build the requests without the wait tool and without `status`.